# Citations as two-level addresses

A citation of a `search_result` block in the Claude Messages API works like an address with two parts. The first part picks one search result out of the request. The second part picks a run of text blocks inside that result. Both parts arrive in an object whose `type` is `search_result_location`, which Claude models such as `claude-opus-5-6` attach to their answers when the results have citations enabled (they are disabled by default).

**The outer part** is `search_result_index`. Counting starts at 0 and continues through every `search_result` block in request order. A result that arrived inside a `tool_result` takes the next number just as a result in a user message does, since only one counter exists.

**The inner part** is the pair `start_block_index` and `end_block_index`. The start is 0-based and inclusive, and the end is exclusive. The `cited_text` field holds exactly the text of the blocks in that range.

Take a result titled "API Documentation" whose `content` array has three text blocks: authentication, rate limits and error handling. The middle block is addressed like this:

```json
{
  "type": "search_result_location",
  "cited_text": "Rate Limits: The API allows 1000 requests per hour per key.",
  "source": "https://docs.company.com/api-guide",
  "title": "API Documentation",
  "search_result_index": 0,
  "start_block_index": 1,
  "end_block_index": 2
}
```

The range from 1 to 2 covers a single block, the second one. A result with only one text block has one possible range, 0 to 1, and its citation returns that block in full.

Custom content documents in Claude's Citations feature follow the same model for the inner part. There too, a citation names a range of developer-supplied text blocks by index.